After a prompt tweak to a restaurant-reservation assistant, the new eval round shows a cost of `$0.00` and a latency of `0.0s`. The developer, whose goal was to cut spend, starts writing a celebratory message to the team.

The claude-api skill's eval hill-climbing workflow (`/claude-api hillclimb`) treats these values as a bug in the runner, the program that executes the eval cases and records result rows. They are not a result. The same verdict covers rows that lack the `usage` or `latency_s` fields behind the cost and latency columns, and any column that did not move the way the round's change predicts. A rule meant to increase searching, with an unchanged tool-call column, would deserve that suspicion. The developer should inspect the round's `results.jsonl` rows for `usage` and `latency_s` and investigate the runner before believing the row.